# How to set up a new plugin for CI publishing with the Plugins API

This one-time setup lets a release pipeline control which version of a plugin is served, that is, delivered to members. The Plugins API is limited to Claude Enterprise organizations and is unavailable to those with HIPAA readiness enabled.

**Before you start.** Use an Enterprise Admin API key that holds both `read:plugins` and `write:plugins`. The plugin has to be organization-owned and live in a `manual` marketplace, since marketplaces synchronized from Git take no uploads.

**1. Find the marketplace.**

```http
GET /v1/organizations/plugin_marketplaces?owner_type=organization&source=manual
```

**2. Create the plugin from your first build.** Send `POST /v1/organizations/plugins` with the marketplace's ID as `marketplace_id`, or leave that field out to use the library marketplace. This build becomes the served version. Save `latest_version_id` from the response, because it is the build's version ID.

**3. Check the content scan.** Organizations can turn on scanning of newly stored versions, with results reported in `content_scan`.

```http
GET /v1/organizations/plugins/{plugin_id}/versions/{version}
```

A `null` value means there is nothing to check. Otherwise, repeat the request every 30 seconds until `content_scan.status` leaves `processing`. Scans mostly finish in about 1–2 minutes, but the API imposes no deadline, so choose one yourself, such as 15 minutes. Continue on `null`, or on `completed` with `pass` or `warn`. Resolve any other result first.

**4. Pin the plugin.** Pinning holds members on one version while later builds are checked. Send the ID you saved even though that version is already served:

```http
POST /v1/organizations/plugins/{plugin_id}

{"served_version_id": "<first build's version ID>"}
```

From now on, uploads are stored without being served. Unpinning is impossible, so each future build you want members to get needs its own promotion through this same request.